**Deciding whether to keep "Claude in Academy" on**

Claude Academy (academy.claude.com) is Anthropic's site for courses and tutorials on AI and Claude. Organizations have a setting called "Claude in Academy" that governs the Claude-powered features on that site. Four questions cover most of the decision.

*What do members gain when it is on?* They can ask Claude questions about what they are learning, and they can use the lesson tools that turn a passage into a diagram or quiz them on it.

*What do they lose when it is off?* Only those features, which members no longer see. Signing in, taking courses and earning badges all keep working, so a training program can run with the setting off.

*Will it change the bill?* No separate charge exists. Each question a member asks in Academy counts toward that member's normal Claude usage, the same as a chat message. If your organization has usage credits turned on, the monthly spend limits you already have apply to these questions.

*Will it change the seat count?* The setting neither adds seats nor uses them up. It does depend on seats, though: a member needs to hold a seat in your organization already in order to use the Claude-powered features.

Keep the setting on if you want seated members to get help inside lessons and you accept that their questions draw on normal usage. Turn it off if you want members to take courses without those features. On Team and Enterprise plans, the Primary owner or an Owner makes the change in Admin settings > Claude Academy, and can do so at any time, so the choice can be revisited.